**How good are the questions that Pratham's Anytime Testing Machine generates? And what's Bloom's Taxonomy?**

The Claude case study on Pratham reports that the Claude-powered Anytime Testing Machine, Pratham's practice assessment system, achieved 90% accuracy in generating questions aligned to Bloom's Taxonomy. Bloom's Taxonomy is an educational framework for assessing the full range of thinking, from basic factual recall up to complex, higher-order reasoning. The 90% figure applies to question generation only. Grading is a separate measure, and there the case study reports accuracy roughly 80% aligned with content experts on rubric-based scoring.